**Q: I'm new to this. The old Claude Desktop package is gone from the Windows machine and I have the offline `.msix` sitting there. How do I install it, and can it wait until tomorrow?**

It can't wait. Provision the offline package of Claude Desktop on third-party (3P) right after the removal, because until then no user has the app and Windows can delete their package folders. Choose the method that matches your session.

From the system account, run Anthropic's Intune script:

```powershell
Install-Claude.ps1 -MsixPath <path to offline .msix>
```

From an elevated session, run this command instead:

```powershell
Add-AppxProvisionedPackage -Online -PackagePath <path to offline .msix> -SkipLicense
```

Substitute the location of your offline `.msix` in either one. Nobody should sign in, sign out, or restart until provisioning succeeds.